**Q: I'm new to all this. My manager suggested Anthropic's Data Analyst plugin, and I don't really get what it would do for me day to day. Can you explain?**

The Data Analyst plugin, from Anthropic's repository anthropics/knowledge-work-plugins, is meant to turn Claude into a data analyst collaborator. Its README lists five kinds of work that it helps with. You can explore datasets, write optimized SQL, build visualizations, create interactive dashboards, and validate analyses before you share them with stakeholders.

For example, one workflow in the README has a user ask for the monthly revenue trend over the past 12 months by product line. Claude writes the SQL query, runs it against the data warehouse, generates a trend chart, identifies key patterns and validates the results with sanity checks.